# Choosing Where the Next Turn Goes: Routing Rules for Claude Opus 5.6

A router that spreads traffic over models or accounts has to consider thinking blocks, the records of reasoning that an application sends back with the history. Ask these questions before routing a Claude Opus 5.6 turn.

**Is the target a different model?** The API drops Claude Opus 5.6 thinking blocks from requests to other models, whereas Claude Opus 5.5 blocks carry over to several. Leave the blocks in the history you send anyway, so that Claude Opus 5.6 can read them after a switch back.

**Is the target a different account?** On the Claude API, accounts are organizations. Claude Opus 5.6 blocks work in the account that produced them or in a linked one and are dropped elsewhere. Claude Opus 5.5 blocks aren't account-bound. Pin each conversation to the account where it started.

**Does the route rewrite the request?** The API checks that the system prompt, tools and messages ahead of a returned thinking block haven't changed. On Claude Opus 5.6, a failing Messages API request gets a "bound to a different conversation" 400 error by default, even where Claude Opus 5.5 might succeed. Omitting an empty thinking block can trigger it, as can a changed MCP server tool list. Reserve system prompt and tool changes for new conversations.

**Does the destination meet the retention requirement?** Unlike Claude Opus 5.5, Claude Opus 5.6 requires 30-day data retention unless the organization is eligible for zero data retention (ZDR) with it. Otherwise the Claude API returns 400, and Claude Models on Google Cloud (Google managed) returns 403 until data sharing is on. Check this first on Legacy ZDR or any cloud platform.